The two top effort levels, `XHIGH` and `MAX`, cannot be combined with thinking turned off on Claude Opus 5. A Claude API request that asks for both comes back as a 400. Java SDK code can fix it in either direction: drop the effort to `HIGH` or below, or let thinking stay on, which is the model's default. Effort is the level set through `OutputConfig`, and the off switch subject to this limit is `ThinkingConfigDisabled`.